**Pre-upgrade audit for a multi-language Claude API codebase**

Moving to API version `2026-10-21` brings some changes that affect only one Anthropic SDK or the `ant` CLI. Search for the following before you upgrade.

| Component | Look for | What changes |
| --- | --- | --- |
| Go SDK | A toolchain older than Go 1.25 | Go 1.25 or later is required. |
| Go SDK | `vertex.DefaultVersion`, `bedrock.DefaultVersion` | Both are removed. |
| Java SDK v3 | `getResource()` on `FoundryBackend` | It becomes `resource()` and returns an `Optional`. |
| Java SDK v3 | `getTimeout()` and related getters on `RequestOptions` | They lose the `get` prefix and return an `Optional`. |
| C# SDK v13 | Sampling options used with `AsIChatClient()` | They are ignored. |
| `ant` CLI 2.0.0 | `--api-key`, `--auth-token` | Both flags are removed. |

Besides `timeout()`, the renamed `RequestOptions` getters are `responseValidation()`, `followRedirects()`, `fallbackState()`, and `openTelemetry()`.

The C# row needs a deliberate text search, because the options are simply disregarded by the `IChatClient` adapters. The affected properties are `ChatOptions.Temperature`, `ChatOptions.TopK`, and `ChatOptions.TopP`.

For CLI scripts whose key is kept in a secret manager, the replacement is a pipe:

```bash
op read op://vault/anthropic/api-key | ant --api-key-stdin models list
```

Note which scripts also feed a request body through standard input. `--api-key-stdin` and `--auth-token-stdin` read that stream to its end, which leaves flags as the place for the body. If such a script must keep its current input, the `ANTHROPIC_API_KEY` or `ANTHROPIC_AUTH_TOKEN` variable is the other way to supply the credential.